**Q: We tried Claude Duet on our Team plan and decided not to keep it. I'm an Admin. Can I shut it off and clear out the data myself?**

You can't do either from the Admin role. On Claude Team plans, only Owners and the Primary Owner can turn Claude Duet on or off, and only those same two roles can delete the organization's Claude Duet data. Admins and Users have neither permission. These are two distinct permissions, one for switching the feature and one for deleting the data, so when you contact an Owner or the Primary Owner, ask for both: turning Claude Duet off and deleting the organization's Claude Duet data.